**SSH requirements for a private Claude Code marketplace**

SSH access to a private plugin marketplace needs two things on the user's machine. First, the key must work without a passphrase prompt, which is the case when it is loaded in `ssh-agent`, for example. Second, the git host must already appear in `known_hosts`. Both follow from how Claude Code runs `git`: interactive prompts are turned off when it adds, installs from or updates a marketplace.